**Organization plugin settings**

**Organization plugin settings**, on the Enterprise Admin Console's **Plugins** page under **Desktop 3P**, sets per-tool rules for a plugin's MCP server whose name matches the **Server name**. In Claude Code in the terminal, Claude can't use a tool set to **Blocked**, and Claude Code asks before using a tool set to **Ask each time**. If **Managed MCP servers** has an entry with the same name, only that entry's **Tool policy** counts, even if the entry has none, so **Blocked** and **Ask each time** belong there in that case.